**Q: I was told Cowork can't touch files on a mapped network drive in Windows. When I tried adding one mid-session, it told me to use the folder picker. Still true?**

That advice is out of date for third-party (3P) deployments. Claude Desktop v1.25927.0, released 2026-08-04, added support for mounting Windows mapped network drives into the Cowork sandbox. With the drive mounted, shell commands and document processing can work with files stored on it. The same release fixed the rejection you ran into, where adding a mapped network-drive folder in the middle of a session failed with a message to use the folder picker.